Between a centrifuge spin and the next wash step, Mei-Ling gets five free minutes, rarely more. Hour-long training videos have piled up unwatched in her browser tabs, and she knows that she remembers little from passive viewing anyway.

The lesson format of AI Fluency for Scientists (beta), a Claude Academy course for working life scientists, suits a schedule like hers. Each lesson takes 2 to 7 minutes, short enough for a gap in a protocol. Most lessons are also hands-on exercises done in Claude, Anthropic's AI, so she types prompts and reads the responses herself. Lesson 15, "Treat the first output as a draft", is an example: it takes 5 minutes and has her give Claude feedback on a list of experiments. Because most lessons are exercises, she should have Claude open while she works through them.